Access to zero data retention (ZDR) on a cloud platform might need setup by the company's Anthropic account team, so the team's confirmation is what tells a company that ZDR is on. Acceptance may also have wide reach: an entire linked project can receive ZDR on Claude Models on Google Cloud (Google managed). A company serving Claude to its customers through any cloud platform should talk to its account team first, and only afterward accept the Platform Zero Data Retention terms.